While sharing a screen, a developer at a language school exposes one secret: the token that the network client presents when it dials out so Claude can reach the class-scheduling tools. She needs to know whether a viewer could now read those calls.

That secret is the connect token of an MCP tunnel in Claude Enterprise, and it authenticates the tunnel client's outbound connection. On its own it doesn't allow reading, because the TLS session from Anthropic to the school's proxy protects the requests. Its holder can divert requests to their own tunnel client, though, and diverted requests can fail.

She should respond to this as a token leak. The picture worsens if the holder also gets the setup token or the private key of the certificate authority or server certificate, since either pairing allows impersonating the proxy and reading requests.